Scripts that use another Claude organization's key are not the only thing to check in a cloud sandbox with `limited` networking. In Claude Managed Agents, a beta feature, the Claude API refuses some calls sent from these sandboxes, so a team auditing its setup should also ask where its workers run. Among the situations that the limited-sandbox restrictions affect is running a self-hosted worker inside the sandbox itself.